**Letting Claude Tag call models on Google Cloud**

To let Claude call models through a Claude Tag Google Cloud identity connection, build a custom role with `aiplatform.endpoints.predict` and grant that. The predefined **Agent Platform User** role (`roles/aiplatform.user`) is the wrong choice because it holds several permissions that run code. One of them allows custom training jobs, which Claude could start even when it lacks `iam.serviceAccounts.actAs`, and a job like that is a route to a Google credential that works outside Claude. That training-job permission is `aiplatform.customJobs.create`, and it should be withheld whether or not Claude acts as a service account.